**Q: I keep seeing links to anthropics/claude-quickstarts on GitHub. What is it?**

Claude Quickstarts is a collection of projects, kept in the GitHub repository anthropics/claude-quickstarts, that helps developers quickly start building applications with the Claude API. Each project in the collection is called a quickstart, and each one is meant as a foundation: you start from it, build on top of it, and customize it for your own needs. The projects cover a range of applications, among them a customer support agent, a financial data analyst, demos for computer use and browser use, an autonomous coding agent, a pull request review crew, and chat apps built on Claude Managed Agents.